**Protecting critical directories from sandboxed removals**

An `rm` or `rmdir` that targets the root `/`, the home directory `$HOME` or another critical system directory is subject to a dangerous-path safety check in Claude Code. That check had a gap, which Anthropic closed as a security fix in release 2.1.116. The feature that had been bypassing it, and stopped doing so, was sandbox auto-allow.